**Q: Someone told me everything in Claude Meetings is free during the beta. Is that accurate, or are there catches for our usage?**

Most of it is free, with one exception and one end date. During the Claude Meetings beta, Claude's notes and transcripts are free on Team and Enterprise plans, and so are the answers it gives in your calls. The exception is an answer that uses one of your connected tools, which counts toward your plan's usage. The end date applies to what Claude builds: the docs, whiteboards and other artifacts it makes in a call are free through February 10, 2027.